**Code review: a tool-call logger built on the Claude API Ruby SDK**

The change under review streams a Claude response and logs the tool input, meaning the arguments that Claude supplies when it calls a tool. `stream` is a new stream from `client.messages.stream` created with `tools:`. The submitted code was:

```ruby
json = +""
stream.each { |event| json << event.partial_json }
puts json
```

**Comment 1: filter the events.** On a new stream with `tools:`, `stream.each` yields raw events as well as helper events, and this block treats them all alike. Tool input fragments come in `Anthropic::Streaming::InputJsonEvent` events, so test for that class before reading `partial_json`.

**Comment 2: drop the string buffer.** Each `partial_json` value is a fragment of the input. Printing fragments suits live progress, but the log wants finished arguments. The accumulated message, which the SDK returns from `stream.accumulated_message`, holds the tool input parsed. Find it in `block.input` on content blocks whose type is `:tool_use`, a Ruby symbol.

**Comment 3: log usage as well.** The ticket asks for output token counts. Final usage sits on the same accumulated message, at `usage.output_tokens`, so store the message in a variable and read both values from it.

Suggested revision:

```ruby
stream.each do |event|
  print(event.partial_json) if event.is_a?(Anthropic::Streaming::InputJsonEvent)
end

message = stream.accumulated_message
message.content.each do |block|
  puts block.input if block.type == :tool_use
end
puts message.usage.output_tokens
```

The revision prints fragments while they arrive, then logs the parsed input of each tool call and the final token count.